Fixing a bug might lead Claude to request a file edit through `text_editor` and later a check through a developer's own test tool. Neither request executes by itself, because the application's code is out of Claude's reach. For each one the application does the work and reports the outcome, and only then does Claude carry on. Repeating these round trips for user-defined and Anthropic-schema tools on the Claude API is the application-driven agentic loop.